"Cowork on third-party platforms" is a guide dedicated to Claude Cowork on third-party platforms. It has a separate companion on security, titled "Claude Cowork Security Overview (Third-party platforms)." Claude Academy lists the two as distinct entries among the references on its "Set up and govern Cowork" page, which is written for an organization's rollout team.